**Q: `AGENT_ID` came back empty and `ant` returned exit code 1, so no agent was made and I can just run it again?**

Check before rerunning. If the failure came from a `--transform` path that matched nothing, the agent was created. The Claude API's `ant` CLI applies `--transform` to the response, so the request has already been sent when the mismatch is found. Take this typo on the beta agents resource:

```bash
AGENT_ID=$(ant beta:agents create \
  --name "My Agent" \
  --model '{id: claude-opus-5-6}' \
  --transform idd --raw-output)
```

The variable is empty because stdout receives nothing, and the exit code is 1, yet the create went through. The error and the response body are on stderr, so look there for the result. The same holds for commands that change a resource: the change is still made.